The Claude iOS app launched on May 1, 2024 as a free download from the Apple App Store. Anthropic listed "Open access" among its features: users across all plans, including Pro and Team, can download the app free of charge. Anthropic said the app was meant to let people access Claude from anywhere, at any time, and announced it on the same day as the Claude Team plan.